A Claude Fable 5.2 refusal (`stop_reason: "refusal"`) that arrives before any output may or may not be billed, and its refusal category decides which. Rate limits work differently: the refused request counts against them whether or not it is billed. A related mechanism, fallback credit, applies when a refused request is retried on another model. It refunds the prompt-cache cost of switching models.